`forceRemoteSettingsRefresh` is one of the keys set in `settings-hipaa.json`, the HIPAA settings example in the anthropics/claude-code repository. It makes Claude Code (local mode) exit at startup if it can't fetch fresh server-managed settings. The check has two limits: it runs at startup only, and it runs only in sessions that fetch server-managed settings.